The OneSignal MCP server, a Model Context Protocol server for OneSignal's customer engagement platform, supports several kinds of investigative work by AI agents. Its Claude marketplace listing says that agents using it can answer product and campaign questions, troubleshoot delivery and engagement issues, and generate insights. The listing presents these abilities alongside exploring platform data and helping to create messaging.